Fatima maintains a script that reads Claude Code's `stream-json` output and looks for the words "Rolled" and "total=" in the result of a dice tool. A teammate added a visual dice display to the MCP server, and her script stopped finding those words, even though the tool still runs.

The change comes from `structuredContent`, the data object that the tool now returns for its MCP App (interactive UI that an MCP server renders inside a Claude conversation) to draw from. When an MCP tool returns `structuredContent`, the `tool_result` that Claude receives in Claude Code is that JSON object as a string, rather than the tool's `content` text. For three 20-sided dice it looks like this:

```json
{"sides":20,"count":3,"rolls":[7,11,12],"total":30}
```

Fatima can update her script to parse that string as JSON and read `rolls` and `total` directly.